A head of engineering asks whether an AI model helps only customers or also speeds up the team that builds the product. Hostinger reports both. Dainius Kavoliunas, Head of Product for Hostinger Horizons, the company's AI website and app builder, said: "Operationally, integrating Claude has significantly accelerated our feature development cycle for Horizons." His reason was that the model understands complex, multi-step instructions, so the team can prototype and deploy new application templates in response to user demand. When users ask for a new kind of app, the team can try one out and ship it. Kavoliunas called this a major competitive advantage for Hostinger. Anthropic's case study presents it as a way Claude has helped Hostinger's bottom line.